# A Mentoring Conversation: Why More Markers Didn't Fix the Prompt Cache

*Two engineers discuss prompt caching in a service built on the Claude API.*

**Dana:** I added `cache_control` markers in several places, and nothing improved. Should I add more?

**Ravi:** Look at ordering first. Those markers are breakpoints: they say where a cached prefix ends. Caching is a prefix match, so a change anywhere in the prefix invalidates all that comes after it. With the wrong order, no quantity of markers helps. With the right order, most caching works for free.

**Dana:** Then where do I begin?

**Ravi:** Trace where `system`, `tools` and `messages` are built, and write down every input that feeds them. Second, classify each input by how stable it is.

**Dana:** I have fixed instructions, the user's message, and a "generated at" time that our template prints in the system prompt header.

**Ravi:** The third step catches that one: check that the rendered order matches the stability order. Stable content must physically precede volatile content. Your timestamp is in the header, so everything after it is uncacheable regardless of markers.

**Dana:** The time changes on every request. Can I keep it at all?

**Ravi:** Eliminate it if you can. Otherwise move it to the very end of the prompt. The same goes for UUIDs and random IDs.

**Dana:** And the markers come after that?

**Ravi:** Yes. Step four is placing breakpoints at stability boundaries, and step five is auditing for silent invalidators, the inputs that change your prefix without your noticing.